Choosing which organization's members to list through the Claude Compliance API is done in the URL itself. The organization's UUID is placed, as a string, between `/v1/compliance/organizations/` and `/users`. In a shell command the value can come from a variable, as in `https://api.anthropic.com/v1/compliance/organizations/$ORG_UUID/users`. That URL segment is the `org_uuid` path parameter, and the List organization users endpoint has no other path parameter.